`workos_event_id`, `directory_id` and `idp_connection_type` are the key fields present when an activity in the Claude Compliance API Activity Feed has `actor.type` set to `scim_directory_sync_actor`. This actor stands for an identity provider, such as Okta, Microsoft Entra ID or JumpCloud, that pushed a change through SCIM directory sync. `idp_connection_type` is nullable, and example values include `OktaSCIMV2` and `AzureSCIMV2`.